# The SCM connector in Claude Code self-hosted environments

A self-hosted environment, in public beta on Team and Enterprise plans, runs Claude Code cloud sessions on your own hosts. Its optional autoscaling orchestrator, started with `claude self-hosted-runner orchestrator`, launches runners as sessions queue. The orchestrator has a group of flags for an SCM connector, but the connector isn't available, and all of these flags should stay unset.

## What it is designed to do

The connector is a standing WebSocket connection from the orchestrator to Anthropic's control plane. Some hosted flows run before a session begins, such as the repository picker and the branch or ref resolver. The connector is meant to let those flows reach a GitHub Enterprise Server host that is routable only from inside your network.

## The flags

| Flag | Default | Meaning |
| :- | :- | :- |
| `--scm-connector-host <host[:port]>` | unset | GitHub Enterprise Server hostname to forward requests to; the port defaults to `443` |
| `--scm-connector-id <n>` | required with the host flag | Numeric ID of your organization's GitHub Enterprise Server connection |
| `--scm-connector-provider <slug>` | `ghe` | Path segment for the provider, matching `^[a-z0-9-]{1,32}$` |
| `--scm-connector-ca-file <path>` | unset | Extra PEM CA bundle for TLS to that host |
| `--scm-connector-host-rewrite <from>=<to_host:to_port>` | unset | End-to-end testing only; redirects the TCP connection and keeps the Host header and TLS SNI as the host flag's value |

## If the host flag is set anyway

The connection never opens, and the orchestrator keeps trying. Every attempt carries the orchestrator's existing environment secret, and retries follow exponential backoff capped at 30 seconds plus jitter. Scaling continues to work, because runners still start as sessions queue.